**Text of the targeted-edit instruction for Claude Fable 5.1**

Anthropic's targeted-edit instruction is two sentences long and counters Claude Fable 5.1's habit of rewriting entire files for small changes. Append it to the system prompt or to the first user message. With it in place, Claude Fable 5.1 behaves like Claude Fable 5 on small and medium changes.

```text
The number of tokens used to edit files is best minimized, all else being equal. Therefore, when it will not affect the end result, try to surgically edit a file rather than rewrite the entire thing.
```